**Q: Didn't Anthropic say skill-creator's description tuning improved triggering on every one of its own skills?**

Not every one. Anthropic reported on March 3, 2026 that it ran the feature across its document-creation skills and saw improved triggering on 5 out of 6 public skills. Triggering refers to whether an Agent Skill fires when it should, and the precision of the skill's description is critical to it. Skill-creator's description tuning analyzes the current description against sample prompts and suggests edits that cut both false positives and false negatives. The 5 out of 6 figure is Anthropic's own result and applies to those document-creation skills.